**Resuming an interrupted Claude Code task after the limit resets**

A task cut off by "You've hit your session limit" or "You've hit your weekly limit" can pick up again automatically after the reset, as long as the developer is on Claude Code v2.1.234 or later. Those messages refer to a seat-based usage window on a subscription plan. Depending on the case, either Claude Code starts the wait unprompted or the developer chooses it through `/rate-limit-options`. Admins who want to decide across their fleet whether the unprompted start happens use the managed setting `autoContinueAtUsageLimit`.